Leave the workspace header off a Claude API request made with an organization-scoped Developer API key, and the reply says "This API key is not scoped to a workspace, so this request must include the anthropic-workspace-id header with the ID of the workspace to use." Either supply the header or switch to a workspace-scoped key. Fill the header with something that isn't a workspace ID, and the reply is "anthropic-workspace-id header must be a valid workspace ID." Both arrive as a 400 `invalid_request_error`.